**The conditional workflow pattern for Agent Skills**

The conditional workflow pattern guides Claude through decision points in an Agent Skill on Claude Platform. Its first step determines the task type, and each answer routes to a named workflow. This document-modification example splits creation from editing:

```markdown
## Document modification workflow

1. Determine the modification type:

   **Creating new content?** → Follow "Creation workflow" below
   **Editing existing content?** → Follow "Editing workflow" below

2. Creation workflow:
   - Use docx-js library
   - Build document from scratch
   - Export to .docx format

3. Editing workflow:
   - Unpack existing document
   - Modify XML directly
   - Validate after each change
   - Repack when complete
```